**Q: Where in Stairwell's platform does Claude get used? I'd like the breakdown.**

Anthropic's case study on the cybersecurity company Stairwell lists three ways Claude enhances its security platform:

1. **Threat Analysis:** Security analysts use Claude to analyze detailed technical reports about suspicious file behaviors and convert complex findings into clear, actionable summaries.
2. **Code Intelligence:** The team uses Claude for internal code generation and codebase search.
3. **Security Reporting:** Claude transforms raw security data into accessible reports that help teams quickly understand and respond to threats.

Together, the case study says, these let Stairwell deliver security analysis that would typically require extensive expertise to interpret. Core malware detection is handled by Maleval, Stairwell's proprietary system.